The "Probe SDK Preflight Readiness Gate" is a use case in the Zoom plugin, a partner-built Claude plugin in Anthropic's knowledge-work-plugins GitHub repository that helps plan, build and debug Zoom integrations. Its recommendation is to run Zoom's Probe SDK before the flows in which a user joins or starts a meeting or session. The point of running it at that stage is to detect device, browser and network issues early.